**Q: I've been running Postgres on Render for a while. Could I have an agent insert or delete rows with SQL through the Render connector for Claude?**

Not with SQL through this connector. Render's official MCP server, which is the Render connector in the Claude marketplace, can run SQL against your Render Postgres database, but only read-only SQL. An agent can query your data to answer questions, while statements that insert or delete rows fall outside what it runs. Its tool list includes `query_render_postgres`, and the access is scoped to a workspace you choose.